Signals of dissatisfaction from real users came to power a development flywheel for one team, according to the description of its conference talk. The flywheel grew out of an evaluation system that the team had built to be replayable and driven by rubrics. This account belongs to Descript's session at Code w/ Claude 2026, Anthropic's developer conference, which was titled "Evals for subjective, stateful agents."